A data warehouse administrator knows many colleagues hold broad table permissions they have never used. Now an AI agent will act under those same permissions, and she asks whether unused access suddenly matters.

Cyera's research across 2.4 million workers found that employees typically access only 4% of the data they are granted, whereas agents can use whatever their permissions allow. Anthropic's case study describes how Cyera handled this when rolling out Claude Cowork to about 1,500 employees, which put Snowflake in front of people who had never queried it. The company used what Joe Tustin, its Principal Technologist for Applied AI, calls "Cyera on Cyera": it ran its own security platform internally to map who could reach which Snowflake tables, then re-scoped permissions where needed.